Tomasz, a backend developer, is considering a Claude Code add-on that promises to run a tidy-up script after each action Claude takes. He works with the Claude Code sandbox on and expects it to contain that script.

The sandbox won't contain it, because the add-on is a plugin that uses hooks. A plugin's hooks run as shell commands at points in Claude Code's lifecycle, such as before or after a tool call. Command hooks run with his full user permissions, and Claude Code runs hooks outside the sandbox. The sandbox and permission rules cover the tool calls Claude makes, and a hook is code the plugin runs by itself.

Before installing, Tomasz should open the plugin's directory and read `hooks/hooks.json`, which holds the command each hook runs. The **Will install** section in the `/plugin` details pane shows only that a hook exists.